Argo CD and `kubectl apply` deployments of a Claude Enterprise MCP tunnel fall back on the Helm procedure when they replace a connect token, the credential that the tunnel client reads at startup. Kustomize counts as part of the `kubectl apply` case. The rule is conditional: where your tool has instructions of its own, use those, and wherever it has none, follow the Helm instructions.